Inputs and outputs stay on premises when all of Claude's inference (the computation that turns a request into a response) runs on AI infrastructure in the customer's own data center. Anthropic describes such a setup, in which Amazon Bedrock serves Claude from inside an AWS AI Factory at the customer's site. Available in approved geographies as of Dec 2, 2026, this arrangement is called Claude via AWS AI Factories.